A consultant who works across several Anthropic workspaces registers her endpoint in the Console, starts an agent session and watches it finish. Her server never gets called, and nothing reports a failure.

Anthropic webhooks are workspace-scoped, as the Slack × Claude Managed Agents quickstart in the claude-quickstarts repository points out. An endpoint registered in the Console receives events only for sessions in that same workspace. When the credentials come from workspace A and the endpoint was registered in workspace B, the result is zero deliveries, silently.

To fix it she compares two places. The workspace picker on the Webhooks page has to match the Workspace column on her API key. If she authenticated through the CLI, it has to match the workspace that `ant auth login` signed her into.